**Before I type `/claude-api managed-agents-onboard`: is it a one-shot generator, or will it need me at the keyboard?**

Plan to be there, because it runs as an interview. This subcommand of the `claude-api` skill, which ships with Claude Code, scaffolds a new agent for Claude Managed Agents (beta). During the interview it explains the mental model of Agent configs versus Sessions, templates an agent config, configures environments and tools, and sets up the session loop. At the end it emits runnable code in your language. The skill covers Python, TypeScript, C#, Go, Java, PHP, Ruby and cURL. It also teaches the mandatory flow in which each agent is created once and referenced by ID, with a session for every run.